The daily-production-report skill in Anthropic's Claude for Manufacturing plugin requires each reschedule proposal to trace its consequences. The proposal lists every job that the move pushes and states where each one lands. It also names the commitments that are still not met once the move is made. The skill's reference file, `reschedule-scope.md`, adds a warning in bold: "A proposal that claims nothing misses is the one to distrust most."